# Worked example: diagnosing thinking-related 400 errors in Go

Each case below is a Claude API request sent with the Anthropic Go SDK. The `Thinking` field of `anthropic.MessageNewParams`, which controls Claude's internal reasoning, holds one of two values:

```go
// Budget-based: a token budget for thinking
Thinking: anthropic.ThinkingConfigParamOfEnabled(2048),

// Disabled: no thinking, on models that allow it
Thinking: anthropic.ThinkingConfigParamUnion{OfDisabled: &anthropic.ThinkingConfigDisabledParam{}},
```

**Case 1: budget of 2048, `MaxTokens` 16000, a model older than Claude 4.6.** This is valid. The budget meets the 1024 floor and is smaller than `MaxTokens`. A budget of 512 would be too low, and one of 16000 would not be below the limit.

**Case 2: the same budget on Opus 4.7.** The API answers 400. `ThinkingConfigParamOfEnabled` has been removed for Opus 4.7+, Sonnet 5+, Fable 5/5.1/5.2 and Mythos 5/5.1/5.2. On Opus 4.6 and Sonnet 4.6 its status is deprecated.

**Case 3: disabled on Claude Opus 5 at effort `max`.** Effort is the cost-quality setting, and this combination returns a 400, as does `xhigh`. Dropping effort to `high` or below makes the disabled setting acceptable on Claude Opus 5.

**Case 4: disabled on Claude Sonnet 5.6 at a lower effort.** The result is still a 400. Claude Sonnet 5.6, Claude Opus 5.6 and Claude Opus 5.5 reject `OfDisabled` whatever the effort, and they reject a budget too. The remedy is to remove the disabled value and reduce `Effort` under `OutputConfig`, which sets how deeply those models think.